**Q: I'm adding a config validator for our beta headers. If someone types a `server-side-fallback-` value Claude doesn't know, is it just ignored?**

No, the request fails. The Claude API accepts exactly two values for the server-side refusal fallback beta, and any other value starting with `server-side-fallback-` returns HTTP 400. An allowlist in Python is short:

```python
ALLOWED_FALLBACK_BETAS = {
    "server-side-fallback-2026-06-01",
    "server-side-fallback-2026-07-01",
}
```

These betas enable the `fallbacks` parameter, which re-runs a refused request on another model within the same call. Your validator can check one more rule: an array such as `[{"model": "claude-opus-4-8"}]` works with either value, while the scalar `fallbacks: "default"` needs `server-side-fallback-2026-07-01`.